**Q: I've built my scVI model and I'm staring at `train()` with no idea what to pass. Is there a worked example, and how can I see how training went?**

The scRNA-seq integration reference in the scvi-tools skill of Anthropic's bio-research plugin trains scVI for at most 200 epochs with a batch size of 128. It turns early stopping on and sets the patience to 10. Afterward it plots the training history recorded under the key `elbo_train` in `model.history`:

```python
model.train(
    max_epochs=200,
    early_stopping=True,
    early_stopping_patience=10,
    batch_size=128
)

model.history["elbo_train"].plot()
```

In this code, `model` is the object created with `scvi.model.SCVI` after the data was registered through `scvi.model.SCVI.setup_anndata`.